**Q: We've planned our phased launch of Claude Design, designers first and the wider company later. Beyond the settings, how do I help people actually adopt it?**

Four practices are recommended for a Claude Design rollout in a Team or Enterprise organization:

- Announce each phase clearly so people know when their turn is coming.
- Consider running a short training session or office hours during the early phases.
- Establish a feedback channel for improvements to the design system, the shared setup that keeps projects true to your brand, typography, color palette, and component patterns.
- Share examples of creative uses of Claude Design internally to help foster creativity.